Amara wrote a recovery script that replays every earlier message after her agent is refused access to a bucket, and then waits for an idle signal that sometimes never comes. Her agent runs on Claude Managed Agents on Amazon Bedrock (beta API), and both habits are wrong for an `s3_access_denied_error`, the `session.error` raised when S3 refuses the sandbox's execution role or the bucket belongs to another account.

Its `retry_status` is always `exhausted`, so the cause has to be fixed first. Then one new message makes the session try its mounts and copies again. Messages the session already accepted are kept and must not be resent.

The error can end a running turn with the stop reason `retries_exhausted`. If the session was idle already, it keeps its existing stop reason and no `session.status_idle` event follows, so her script cannot block on one.